The goal, in the math-proof plugin's siege skill, is one particular claim in the ledger, the judge's record of proved, refuted and open claims. It is set in round 1, and the judge may set a new one in a later round. In particular, once the goal is proved the judge may raise it to a more significant statement. The proved goal then remains in the ledger as the fallback result, and the judge returns to it if two waves bring the raised goal no nearer.